Vaults and credentials are the authentication primitives of Claude Managed Agents, which is in beta. A developer registers credentials for a third-party service one time and then refers to them by ID whenever a session is created. Three burdens go away as a result: there is no secret store of your own to operate, tokens don't have to be sent along with every call, and it stays clear which end user the agent was acting on behalf of.